Inside a note-taking app, power users pick a Claude model from a dropdown for quick title suggestions. The developer wants the dropdown to offer only models that can answer with no reasoning step, and has been building the list by trial and error.

Turning off thinking is a stable Claude Platform feature, and these model IDs support it:

- `claude-opus-5`
- `claude-opus-4-8`
- `claude-opus-4-7`
- `claude-opus-4-6`
- `claude-opus-4-5-20251101`
- `claude-sonnet-5-5`
- `claude-sonnet-5`
- `claude-sonnet-4-6`
- `claude-haiku-5-5`
- `claude-haiku-4-5-20251001`

The off setting is not uniform across them. Claude Sonnet 5.5 takes `between_tools`, whereas Claude Opus 5 and Claude Haiku 5.5 take `disabled`, all three at `high` effort or lower. Claude Sonnet 5.6 is absent because its thinking is always on. The feature is eligible for ZDR (zero data retention), with restrictions that apply to Covered Models.